# How to finish setting up Claude Desktop on 3P after the automatic copy

Claude Desktop on third-party (3P) can automatically copy the sessions it stored on your computer under an earlier third-party configuration. On version 5.11492.0 or later, projects and other items come with them. Once the sessions appear in the sidebar, work through these steps.

1. **Check each project's instructions.** In Claude Desktop 20.12914.0 or later, new tasks use a copied project's instructions immediately, except when the project was already on this computer. If you run an earlier version, or an earlier version copied the project, the instructions wait until you accept them.
2. **Add project links again.** The copy leaves a project's links behind.
3. **Look over memory and global instructions.** Your global instructions come across, and so does your memory unless you paused it. New tasks start using them right away. Any instructions you had already set under the new configuration are kept.
4. **Sign in to connectors.** Connector sign-ins are not copied.
5. **Attach files to Code sessions again.** Files you attached to them do not come over.
6. **Set preferences again.** The model, per-tool permissions, notifications, and **Always allow** choices are all left out.
7. **Confirm tool settings.** With 20.12914.0 or later, tools and connectors you turned off stay off, and tools set to ask keep asking. The exception is a connector that has another name in your organization's configuration, so check those connectors by hand.